**The login link that the browser page rejects**

Oleg's provisioning script runs on a remote machine and must give a person what they need to finish a sign-in for an MCP server. He generated a link, but the web MCP Inspector refuses it.

The right tool is the Inspector CLI's `--print-handoff` flag:

```bash
mcp-inspector --cli --server-url https://api.example/mcp --print-handoff
```

It prints a JSON block for `--server-url` and exits. The block holds `deepLink`, `portForwardCmd`, `oauthStatePath` and `apiToken`, which is everything a remote script needs to drive the browser side. The `deepLink` takes a browser straight to a connected Inspector.

The rejection points to a missing variable. The shell must export the same `MCP_INSPECTOR_API_TOKEN` value that the running web Inspector uses. Without it, the `deepLink` carries no `autoConnect` token and the web client rejects it.